**Q: Writing the trace logger for my Claude app's eval runner. Tool results sometimes include binary data. Inline it, save it, or drop it?**

Save it separately. Raw base64 or binary blobs embedded in trace text bloat the file and render as noise. Write each image or binary payload to a sidecar file, meaning a separate file kept with the flow's outputs, and put a markdown reference in the trace at the point where the payload appeared. Dropping is the last resort: a bare placeholder such as `<[binary: 12kB]>` is only for a payload that genuinely isn't worth keeping. With a sidecar, the analyzer subagent that studies failures during hill-climbing can still open the real file.